**Q: I assumed the Flexport plugin in the Claude marketplace has one general search tool for looking up ports, addresses and so on. Is that how it's set up?**

No, the Flexport plugin splits these lookups across five network search tools, all named with the prefix `network_search_`:

- `network_search_addresses`
- `network_search_company_entities`
- `network_search_google_addresses`
- `network_search_hs_codes`
- `network_search_ports`

Addresses appear twice in that set, once in `network_search_addresses` and once in `network_search_google_addresses`. The remaining three are named for company entities, HS codes and ports. The Claude marketplace listing gives searching logistics reference data as one of the things that the plugin helps users do, and these five make up part of its 16 listed tools.